HTTP 200 is the reply both when a Zoom webhook comes from an installed customer and when it comes from an account with no installation record, once the signature has passed. The difference lies in what happens beforehand. An unknown account only produces a log line, while an installed account has its event dispatched by name:

```javascript
switch (event) {
  case 'meeting.started':
    await handleMeetingStarted(accountId, payload);
    break;
  case 'recording.completed':
    await handleRecordingCompleted(accountId, payload);
    break;
}
```

That switch is the body of `processEventForCustomer`, part of the multi-tenant webhook example in the partner-built Zoom plugin's Marketplace Publishing & ISV Guide.